**The Bitsight plugin for Claude**

Bitsight is one of the plugins listed in the Claude marketplace. It lets a person put questions about security ratings, vendor risk, findings, alerts and threat intelligence to Claude in plain language. The questions run on the Bitsight access that the person already has.

The component that does the connecting is the Bitsight MCP server, which links Claude to an organization's Bitsight data and to the full Bitsight API. It is offered as an alternative to two kinds of work: building an integration, and writing API calls by hand. The user states what they want in ordinary words. Bitsight's listing says that Claude then finds the right operation across 1,000+ endpoints, which cover security ratings, findings, alerts, vendor portfolios, third-party risk and threat intelligence.

Reading data is one of the server's key capabilities. Five kinds of Bitsight data can be pulled into the conversation:

- company ratings
- findings
- alerts
- vendor portfolios
- threat intelligence

The server works with four Bitsight offerings, each known by an abbreviation. Security Posture Management is SPM, Continuous Monitoring is CM, Vendor Risk Management is VRM, and Bitsight Threat Intelligence is CTI. An analyst who wants a company's rating can ask Claude for it and receive the data in the chat, with no API call to write.